Sailors plan passages with a weather-briefing assistant that was tuned on `claude-opus-4-7`, and the developer has no wish to retune it. Long planning chats have become slow to start, though. Does sending only new messages require a newer model?

It doesn't. Message threads, a Messages API beta that stores the conversation server-side for a short time, support these Claude 4-series models:

- Opus: `claude-opus-4-8`, `claude-opus-4-7`, `claude-opus-4-6`, `claude-opus-4-5-20251101`
- Sonnet: `claude-sonnet-4-6`
- Haiku: `claude-haiku-4-5-20251001`

Since `claude-opus-4-7` is listed, the assistant keeps its model. It adds the `message-threads-2026-08-12` beta header to every request and `"thread": {"type": "create"}` to the first one, then sends later turns with `"thread": {"type": "continue", "previous_message_id": "<previous id>"}`. The `model` value is fixed for the life of a thread.